The supported model list for structured outputs, the Claude feature that works from a JSON schema, breaks down by family:

* Fable: `claude-fable-5-2`, `claude-fable-5-1`, `claude-fable-5`
* Mythos: `claude-mythos-5-2`, `claude-mythos-5-1`, `claude-mythos-5`, `claude-mythos-preview`
* Opus: `claude-opus-5-6`, `claude-opus-5-5`, `claude-opus-5`, `claude-opus-4-8`, `claude-opus-4-7`, `claude-opus-4-6`, `claude-opus-4-5-20251101`
* Sonnet: `claude-sonnet-5-6`, `claude-sonnet-5-5`, `claude-sonnet-5`, `claude-sonnet-4-6`
* Haiku: `claude-haiku-5-5`, `claude-haiku-4-5-20251001`

Support doesn't mean identical behavior: some rules and limits differ on Claude 5.5 and earlier models.